**We use a GitHub environment named `production` for deployments, and I wrote my Claude federation rule against the `main` branch subject. What should a deploy job match on?**

Match the environment. When a deployment is environment-gated, the `sub` claim in GitHub's identity token takes the form `repo:<owner>/<repo>:environment:<name>`, which differs from the `ref:refs/heads/<branch>` ending used for a push to a branch. In your Workload Identity Federation (WIF) rule, set:

```json
"subject_prefix": "repo:your-org/your-repo:environment:production"
```

The second half of the setup happens in GitHub and not in the Claude Console: gate the `production` environment with required reviewers. The rule then trusts GitHub Actions runs deploying to that environment, and GitHub's reviewer gate stands in front of them.